One rep on Ingrid's six-person team at a packaging manufacturer started letting an AI assistant do his homework before customer calls, and he says it frees up part of each day. Ingrid has to decide whether to leave it as his personal habit or push for everyone to work that way.

Anthropic takes a position on this in its article "Building an AI-native revenue organization," dated September 15, 2026. It says individual reps can save time every day when they hand over call prep to Claude, "but when the whole team adopts it, the benefits compound." On Anthropic's reasoning, the single rep's daily saving is real, and the larger gain comes from team-wide adoption. That points Ingrid toward bringing all six reps in, and Anthropic's guide of the same name covers how to roll out Claude across a sales organization.